**Mid-conversation tool changes and the prompt cache**

Mid-conversation tool changes is a Claude API feature that preserves the prompt cache when the set of tools is edited between turns of a conversation. Tools can be added, and they can be removed. It was released in beta on July 24, 2026, for Claude Fable 5, Claude Mythos 5, Claude Opus 4.8 and Claude Opus 5. Requests opt in with a beta header:

```
anthropic-beta: mid-conversation-tool-changes-2026-07-01
```